Members' calls can land on either of two Compose projects from a specific moment in a no-gap change to a Claude Enterprise MCP tunnel: when the new project's tunnel client connects. On a single Docker Compose host, with the new project's name in `NEW`, this command triggers that moment and prints the client's log:

```bash
docker compose -p "${NEW:?}" up -d && sleep 5 && docker compose -p "$NEW" logs tunnel-client
```

Missing `relay authenticated`, or seeing `at capacity`, means the check failed and you don't move on.